**Comparison: where each Android variable for the Zoom Video SDK comes from**

The video-sdk skill of the partner-built Zoom plugin, a Claude plugin in Anthropic's knowledge-work-plugins repository, has an Android reference whose table lists five environment variables. Sorted by origin, they fall into four groups.

| Origin | Variable | Required? | Purpose |
| --- | --- | --- | --- |
| Zoom Marketplace -> Video SDK app -> App Credentials | `ZOOM_VIDEO_SDK_KEY` | Yes | Video SDK credential pair |
| Zoom Marketplace -> Video SDK app -> App Credentials | `ZOOM_VIDEO_SDK_SECRET` | Yes (server only) | Token/JWT signing |
| The developer's backend deployment config | `VIDEO_SDK_TOKEN_ENDPOINT` | Yes | URL the Android app fetches its token from |
| The app's workflow | `VIDEO_SDK_SESSION_NAME` | Runtime | Session/topic id |
| The app's user profile | `VIDEO_SDK_USER_NAME` | Runtime | Display name in the session |

Only two values come from Zoom Marketplace. The key and the secret sit together under App Credentials, and both are required. They differ in placement, since the secret alone is marked server-only and is the one used to sign tokens (JWTs, or JSON Web Tokens).

The token endpoint is just as mandatory, yet Zoom Marketplace is not where the reference sends a developer for it. That URL is taken from the configuration of the developer's own backend deployment.

The last two variables are marked "Runtime" instead of "Yes". Both are generated by the app: the session name, which identifies the session or topic, comes out of the app's workflow, while the user name shown in the session is drawn from the user's profile in the app.